**Q: How do I enter the list of credential helper arguments for Claude Desktop on 3P in the Windows registry or a macOS configuration profile?**

Write it as a JSON string. `inferenceCredentialHelperArgs` is an array of strings that Claude Desktop on 3P passes to the credential helper, the executable that prints the inference token. In a macOS configuration profile or the Windows registry, the array goes in as one string value that holds the JSON text, the same way as the other array-typed keys. To pass `--environment production`, the text of that string is:

```json
["--environment", "production"]
```

Claude Desktop hands each entry of the array to the helper as one argument, in order.